**How much room does a session need once files are copied?**

Add up what a session holds: the attachments that appear under `/mnt/session/uploads`, the results that the agent writes under `/mnt/session/outputs`, and the working directory. With file copying enabled for self-hosted Claude Managed Agents on Kubernetes, where the Files API is in preview, the sandbox's workspace must fit that total. The setting to raise, in every environment's sandbox values file, is `sandbox.workspace.size`.